**`decider: "person"` and `e.isReadOnly` in Claude Code mods**

`decider: "person"` is a value that Claude Code 2.1.304 added to the answer a mod gives to the `tool.check` event. A mod attaches hooks to Claude Code events, and `tool.check` concerns a tool call. With this value in the answer, only the permission dialog or a host's callback can approve the ask. Where nobody can be asked, the ask is refused with the mod's reason.

```
decider: "person"
```

The same release added `e.isReadOnly` to the `tool.check` event, which is set when the tool call is read-only.